**Can I send Claude the screen without being asked?**

*Some computer use batches end on a click, and then I burn a whole API call just so Claude can request a screenshot. Any shortcut?*

There is one. With `computer_toolset_20260801`, when a batch action (several desktop calls in one response) has no closing `screenshot`, capture the screen yourself and add it as an extra `image` block on the batch's final `tool_result`:

```json
{
  "type": "tool_result",
  "tool_use_id": "toolu_01Ppr3sZ3TnE9m6VUu4RyH2K",
  "toolset_name": "computer",
  "content": [
    { "type": "text", "text": "OK" },
    {
      "type": "image",
      "source": {
        "type": "base64",
        "media_type": "image/png",
        "data": "iVBORw0KGgo..."
      }
    }
  ]
}
```

Claude then gets the current state of the screen every time, and you skip the round trip spent waiting for it to ask.